`text.Citations`, where `text` is a `TextBlock` from a response, is the place to read citations in the Claude API C# SDK. Every entry is a `TextCitation`, a union whose `.Value` is the specific citation type. For a block that cites nothing the property is null, so loops write it as `text.Citations ?? []`.

```csharp
foreach (var citation in text.Citations ?? [])
{
    switch (citation.Value)
    {
        case CitationCharLocation c:
            Console.WriteLine(c.CitedText);
            break;
    }
}
```